A yes-or-no router ported from Claude Haiku 4.5 might get back a Claude Haiku 5.5 response that ends right after its `thinking` block, with no answer text. The request was accepted, since existing output limits stay valid on the newer model. One possible cause is that thinking used up a tight allowance, as thinking tokens are counted against it. The setting to inspect in that case is `max_tokens`.